**At what point does an EFS bucket get bound to an Anthropic organization? I hold admin credentials for several and want to know which step to be careful with.**

The step that gives the bucket to a workspace. In the Claude Console, selecting the bucket for a workspace ties it to the organization. In the Admin API, the first attach request that succeeds ties the bucket, its name, its KMS key, and its IAM roles to the organization. Treat the tie as permanent either way.

Before that step, confirm who you're acting as. In the Console, check that you're in the organization whose workspaces will use the bucket. For the API, check that your key or token belongs to that organization. This holds for Amazon S3 customer-owned storage in Enterprise Frontier Safeguards (EFS, beta), which stores a workspace's Sealed Safety Data in your cloud account.